**Q: Our workload is mostly bug fixes, small code generation jobs and some data analysis. The tasks are clearly defined, and we want quick, capable responses. Which Claude model fits?**

Consider starting with Claude Sonnet 5.6. It is the suggested choice when you need both speed and capability for well-scoped coding, agent, and enterprise workloads. Bug fixes, targeted code generation, and data analysis are all among its example use cases, along with content creation, visual understanding, and agentic tool use. Scope is the useful distinction here: complex agentic coding, such as large-scale refactoring or multihour autonomous agents, points to Claude Opus 5.6, while your clearly bounded tasks match Claude Sonnet 5.6.